An IT administrator at a law school manages lab machines that run Firefox, and students joining moot-court practice sessions report that they cannot swap in a background image. He also wonders whether Firefox is safe for the graded final round.

For web apps built on the Zoom Video SDK, the Zoom plugin's troubleshooting guide makes two points about Firefox. First, virtual background requires Firefox 90+, and the remedy is to update the browser. That threshold is higher than the Firefox 75+ that the guide's checklist gives for browser support generally. Second, Firefox has some WebRTC issues, and the guide advises using Chrome if it is critical. For the lab, that means updating Firefox for practice and putting the final round on Chrome.